**If `create()` returns `Ok`, I've been treating Claude's reply as complete. A colleague says there's a field I should branch on first. Which one, in Rust?**

Your colleague means `message.stop_reason`, where the Claude API Rust SDK reports why the reply ended. A returned message can be a refusal or a truncated answer, so match on the field before using the text:

```rust
use anthropic::types::messages::StopReason;

match message.stop_reason {
    Some(StopReason::Refusal) => eprintln!("Refused: {:?}", message.stop_details),
    Some(StopReason::MaxTokens) => eprintln!("Cut off: raise max_tokens"),
    _ => println!("{}", message.text()),
}
```

The variants are wrapped in `Some(...)`, and the last arm handles everything else by printing the reply. If you are building a conversation history, don't pass `add_message()` a reply that is empty, refused or cut off in a tool call.